**The briefing is only one page, so where does all the methodology and detailed data go? I'd hate to lose it.**

It goes into a separate appendix file. The executive-briefing skill in Anthropic's claude-agent-sdk-demos repository, which turns research findings into one-page executive briefings, tells Claude to create that file for detailed information. The skill lists five things for the appendix: the full methodology, complete data tables, source documentation, technical details and extended analysis. This fits the skill's style rule against lengthy background in the briefing, which says to link to an appendix instead.